Each time a user of a coding agent enables a plugin, the developer adds the plugin's tool to the `tools` array of the Messages API request. The next request then misses the prompt cache for the whole long session, because `tools` comes first in the cached prefix.

On Claude Platform, the beta header `inline-tools-2026-09-15` avoids that edit on models with mid-conversation system messages, such as `claude-opus-5-6`. Append a `role: "system"` message with a `tool_addition` block that carries the new tool's full definition. The `tools` array and all earlier messages are sent unchanged, so the cache still hits and the appended message is the only new input to process.

One exception applies: when `tools` contains no non-deferred tool (one declared without `defer_loading: true`), the first tool defined by value costs one full cache miss.